`user.define_outcome` is the default kickoff event for a Claude Managed Agents session (under `client.beta` in the TypeScript SDK) whose job is a single checkable deliverable, such as an artifact, a report or a PR. It takes the place of `user.message` for that kind of job. The event includes a rubric, meaning the criteria you set for the result. The harness grades each iteration against that rubric, and the agent revises its work until it passes.